An equity research assistant notices that the divider under a slide heading slopes slightly, and she wants it perfectly level.

The pitch-deck skill's PowerPoint XML Reference, in the Pitch Agent plugin of anthropics/financial-services, shows a straight connector as a `<p:cxnSp>` element:

```xml
<p:cxnSp>
  <p:nvCxnSpPr>
    <p:cNvPr id="15" name="Straight Connector 14"/>
    <p:cNvCxnSpPr>
      <a:cxnSpLocks/>
    </p:cNvCxnSpPr>
    <p:nvPr/>
  </p:nvCxnSpPr>
  <p:spPr>
    <a:xfrm>
      <a:off x="500000" y="2500000"/>
      <a:ext cx="5000000" cy="0"/>
    </a:xfrm>
    <a:prstGeom prst="line">
      <a:avLst/>
    </a:prstGeom>
    <a:ln w="12700">
      <a:solidFill>
        <a:srgbClr val="E67E22"/>
      </a:solidFill>
    </a:ln>
  </p:spPr>
</p:cxnSp>
```

`<p:nvCxnSpPr>` identifies the connector, while `<p:spPr>` uses `prst="line"` and draws it with `<a:ln w="12700">`, a one-point line in a solid color. The value she needs is in `<a:ext>`: setting `cy="0"` makes the line horizontal. She makes that small change in a backup copy of the deck, as the reference instructs. The color `E67E22` is only a placeholder for a template's brand color.